# Study notes: two assets that build up over time

For an AI-native startup at the Scale stage, Anthropic's Founder's Playbook sets the goal of a defensible moat, an advantage that comes from accumulated depth. Two of the assets it describes grow gradually, one supplied by the founder and one by users.

**Asset 1: captured founder knowledge**

- *Who can build it.* The playbook says agentic AI now allows founders with no coding experience to apply their domain expertise to products that solve sophisticated problems.
- *What goes in.* The inputs are industry jargon, regulatory gotchas, edge cases, frustrations and the reasons why obvious answers to the problem don't work.
- *How it is stored.* Extended conversations, projects and memory in Claude organize this into a structured context that can be searched.
- *How it is reused.* Skills turn recurring workflows into reusable routines that, according to the playbook, Claude runs the same way every time. "How I triage a patient intake form" and "how I audit a commercial lease" are the examples given.
- *The claim.* Over months the material becomes "a proprietary knowledge substrate that no generalist AI can match."

**Asset 2: accumulated user data**

- *What goes in.* Users produce behavioral signals, such as the outputs they accept or reject, and these shape the roadmap.
- *How it compounds.* Each improvement raises the product's usefulness, which increases usage, which yields more feedback and so more improvement.
- *What the company learns.* With time it comes to know the specific patterns, preferences and edge cases of its own user base.
- *The claim.* The playbook argues that such data is time-locked and context-specific, and that a copycat can neither recreate nor buy it.